**I have an aliased admin block and a plain `provider "anthropic"` block. Which `ant` profile should be active when I run Terraform locally?**

Your workspace login. At a terminal, the block without an alias uses the active profile, while the block with `alias = "admin"` names its organization-level profile through `profile`. The unaliased block manages Managed Agents resources, which need a credential acting in one Claude API workspace.

An `org:admin` login to the `admin` profile makes that profile active, so check and switch back:

```bash
ant profile list
ant profile activate <profile>
```

The list marks the active profile with `*`. If you have no workspace login, run `ant auth login --profile default`. This applies to the beta `anthropics/anthropic` Terraform provider.